**I'm used to connectors. How much can Claude see once it's working in my browser, and should I handle it differently?**

The basic rule matches connectors: Claude sees what you see. The difference with Claude in Chrome, which lets Claude read, click and navigate websites in Chrome, is reach. On the open web, what you see includes anything you have access to. Be deliberate, then, about what you give Claude access to. For sensitive sites, do two things: narrow what Claude can act on, and review the actions before you approve them. By default Claude in Chrome asks before sensitive actions and lets you approve or deny each one, which gives you the moment to do that review.